**Q: My understanding is that the co-browsing design in the Zoom plugin (anthropics/knowledge-work-plugins) involves only the customer's browser and the agent's, so I don't need a backend. Correct?**

No, there is a third component, and you run it yourself. The plugin's customer support co-browsing guide lays out three parts. The customer browser views the form or page, shares a PIN and gets assistance. The support agent views the customer, provides guidance and draws annotations. Those two sides are kept in sync with each other. Connected to both is the component the guide labels "Your Auth Server", which generates JWTs (signed tokens), logs sessions and tracks agents. Setting up that authentication server is the guide's first implementation step.